# Where to act on each MCP tunnel proxy message

Messages in the proxy log of a Claude Enterprise MCP tunnel point to different places. The proxy relays requests from the tunnel to your MCP servers by route, a name paired with a server's internal URL. Research preview tunnels need release 3.0.0 or later for this table to apply.

| Log message | Where to act | Action |
| --- | --- | --- |
| `upstream connection failed`, `DNS lookup failed` | Network path | From the proxy's pod or container, verify the route's host and port, DNS, and firewall or network policy rules. With the Helm egress policy on, make sure that `networkPolicy.egress.mcpServers` includes the server. |
| `IP validation failed` | Resolved address | Run `dig +short docs-mcp.example.corp`, using your server's hostname, on the proxy's host or from a cluster pod on Helm. |
| `request completed` with 301, 302, 307, or 308 | Connector URL | Use the final path, keeping any trailing slash. |
| `tls handshake failed`, once, while reconnecting | Nowhere | This line is expected. |
| `tls handshake failed` per request | Certificates or route name | Anthropic is rejecting the proxy's certificate, so check each cause. |

Three rows need more detail. IP validation stays enabled, and allowing a further address range is right only when the resolved address is legitimate. A redirect comes from your server, because the proxy returns responses unchanged. Among the causes of repeated handshake failures are a server certificate that expired or didn't renew, and a certificate of your own that misses a requirement. For the latter, check the certificate and renew it with one that passes.